A support manager at a software firm watches the queue grow each week, and hiring is frozen. She wants to know whether any company has gotten a fixed team through more tickets by handing the first read of each one to an AI.

Anthropic's customer story about Impel describes such a case. Impel builds vertical AI solutions, meaning AI specialized for one industry, for automotive dealers and OEMs (vehicle manufacturers). According to the story, its support reps handle 20% more cases with Claude-based triage agents.

The agents do two things. They read open cases against the history of the customer's account, and they draft resolution notes. The 20% figure is the result reported for Impel's support reps, and the story adds that the time those reps reclaimed goes to platform migrations and other projects.